**Worked example: letting Claude remember a health detail**

Dana uses Claude on a Pro plan with memory on, so Claude carries context from one chat into the next. It already knows her role, her current projects, her colleagues, and how she likes answers written. These belong to the everyday context that memory keeps, along with places, technical preferences, and coding style. Anthropic applies safeguards and evaluations to memory to help keep users safe.

While planning workouts, Dana asks Claude to remember a medical condition that she is tired of re-explaining. Health is a sensitive topic, like race, ethnicity, religious beliefs, politics, and gender identity, and Claude doesn't store such topics by default. Because this is the first time Claude has declined a memory for that reason, it shows a one-time notice in the chat. Dana can opt in there, or turn on **Include sensitive topics in memory** in Settings > Your Claude (Settings > Memory in the older layout).

She turns it on. Her earlier mentions aren't saved retroactively, so she states the detail again. Claude saves it, and a notice appears above the message box so she can review it or update her settings. That notice appears with every sensitive save. On an older version of Claude for iOS or Android, she would see no notice and nothing sensitive would be saved.

To check the result, Dana opens Settings > Your Claude and selects "Manage" next to **Your memory**. Everything is listed under **Topics**. She opens the topic and fixes a word with the edit icon, and the change applies to every conversation from then on. "Delete" would remove the topic. She could also tell Claude in a chat what to change or forget, which takes effect in her next conversation.

If Dana declines the notice or later turns the setting off, Claude removes the sensitive items already saved.